**Question:** I'm writing the SSH allowlist for Claude Desktop on 3P. Does `*.dev.example.com` cover only one subdomain level, and can I pin an entry to a single port?

**Answer:** It covers more than one level, and you can't pin a port. In Claude Desktop on third-party (3P), `sshHostAllowlist` decides which hosts SSH remote sessions (version 1.40609.0 or later) can connect to. Each entry is an exact hostname, an IP address, or a `*.` wildcard. The entry `*.dev.example.com` matches `dev.example.com` itself and any subdomain of it at any depth. Matching is case-insensitive and ignores a `user@` prefix, so the account name in the address plays no part. Entries do not restrict the port.